The official Model Context Protocol (MCP) SDKs all support two kinds of transport protocol: local and remote. A transport is the means by which an MCP client and an MCP server communicate. Both kinds are available in each of the ten SDKs, which cover TypeScript, Python, C#, Go, Rust, Ruby, Swift, Java, PHP and Kotlin. The SDK page for each language provides installation instructions, documentation and examples.